A QA tester finds that a profile request fails for signed-in users and wants Claude Code to track down the cause. Anthropic's agentic coding guide recommends specifying precise expected versus actual behavior, written as clear acceptance criteria, meaning the conditions that a fix must meet. Its example reads: "Expected: API returns 200 status with user data. Actual: Returns 401 with 'invalid token' message." According to the guide, a statement in this form gives Claude Code concrete targets to work toward. The tester should also include relevant file contents: the specific code files, configuration files or data that relate to the issue. The guide's reason is short: "Claude Code can't debug code it can't see."